# How to run an Agent Skills test case with and without the skill

An eval (structured evaluation) of an Agent Skill executes each test case two times, once with the skill and once without it or with an earlier version, so that there is a baseline for comparison. These steps use a skill named `csv-analyzer` and a no-skill baseline.

1. **Create the workspace.** Put `csv-analyzer-workspace/` alongside the `csv-analyzer/` skill directory. Each pass through the full eval loop has its own `iteration-N/` directory, so begin with `iteration-1/`. Inside it, give the test case an eval directory such as `eval-top-months-chart/`, containing `with_skill/` and `without_skill/`.

2. **Start from a clean context.** Nothing from earlier runs or from developing the skill should carry over, because the agent must follow only what `SKILL.md` tells it. In an environment with subagents, such as Claude Code, each child task starts fresh and is isolated naturally. Where subagents are unavailable, open a separate session per run.

3. **Launch the with-skill run.** Supply four things: the skill path, the test prompt, any input files and the output directory.

```
Execute this task:
- Skill path: /path/to/csv-analyzer
- Task: I have a CSV of monthly sales data in data/sales_2025.csv.
  Can you find the top 3 months by revenue and make a bar chart?
- Input files: evals/files/sales_2025.csv
- Save outputs to: csv-analyzer-workspace/iteration-1/eval-top-months-chart/with_skill/outputs/
```

4. **Launch the baseline run.** In another clean context, send the identical prompt, omit the skill path, and save to `without_skill/outputs/`.

Repeat steps 2 to 4 for each remaining test case, giving each its own eval directory.